**Q: I figured turning the Files API or the Skills API on and off would be logged under one shared "API access" entry. Is that how the compliance activities endpoint does it?**

No, each API has its own update type. In the response of `GET /v1/compliance/activities` on the Claude API, a `ClaudeOrganizationSettingsUpdated` activity lists setting changes in its `updates` array. An entry with `type` `files_api_enabled` records that the Files API was turned on or off for the organization, and `skills_api_enabled` records the same for the Skills API.

```json
{
  "type": "skills_api_enabled",
  "previous_value": false,
  "current_value": true
}
```

The two types share a shape: `previous_value` (before) and `current_value` (after) are each an optional boolean or null.